**Q: If I put `${JWT_SECRET}` in the Claude apps gateway config and forget to set that env var, it just becomes an empty string, right?**

No, the gateway refuses to start. In the Claude apps gateway's `gateway.yaml`, a `${VAR}` reference resolves at boot to the environment variable named `VAR`, and boot fails when that variable is undefined. In your example, `JWT_SECRET` has to be defined in the gateway's environment before launch. This form is the right choice when secrets arrive as container environment variables, or when AWS Secrets Manager delivers them through env injection. For secrets that arrive as mounted files, the gateway has a second form, `${file:/path}`.